**Q: Is there a single event for people being added to or removed from a Claude Code Security scan project, or do I need several filters?**

One activity type covers it: `claude_code_security_scan_project_member_updated`, available from the Compliance API at `GET /v1/compliance/activities`. It records that a person's access to a Claude Code Security scan project was granted, changed or revoked. `member_id` is the tagged ID of the member whose access changed, and `scan_project_id` identifies the project. The `action` field separates the cases, with the values `"member_added"`, `"member_role_changed"`, `"member_removed"` and `"unspecified"`. Handle `"member_removed"` with care, because a member who becomes the project's owner is also recorded that way and keeps access as the owner.